"Can I just test this myself from the server's shell?" asks the developer of a community radio station's playlist-archive MCP server. The containers are running and an Owner has added the connector. For a Claude Enterprise MCP tunnel on Docker Compose, the end-to-end test is done in claude.ai by a member of the organization.

The member does three things:

1. Finds the tunnel's connector in their connector settings in claude.ai.
2. Clicks **Connect** to sign in.
3. Asks Claude to use one of the connector's tools, such as looking up last week's jazz show.

A real tool call is the only check that proves the tunnel's domain and certificate are correct. The developer's part comes within 2 minutes afterward: searching the log of the stack's proxy, `mcp-proxy`, for a `request completed` line with the connector's hostname in `request_host` and `status` `200` or `202`.